# Design note: moving an agent from Claude Sonnet 5.5 to Claude Sonnet 5.6

**Starting point.** A tool-using agent calls Claude Sonnet 5.5 on the Claude API with `thinking: {"type": "between_tools"}`, the setting that turns off up-front reasoning on that model. Claude Sonnet 5.5 then responds without thinking first. The notes it writes between tool calls, called progress updates, come back as `thinking` blocks with summary text. The agent shows them to users and passes them back to the API unchanged with the rest of the turn.

**Change 1: the setting stops working.** Claude Sonnet 5.6 always thinks and rejects `"between_tools"` with a 400 error:

```text
"thinking.type.between_tools" is not supported for this model. Use "thinking.type.adaptive" and to minimize thinking, set "output_config.effort" to "low".
```

Claude Sonnet 5.6 is absent from the list of models that can turn thinking off, where the Sonnet entries are `claude-sonnet-5-5`, `claude-sonnet-5` and `claude-sonnet-4-6`.

**Change 2: cost and latency.** Thinking can add to both, so the migration should begin at `low` effort. The relevant JSON request fields become:

```json
{
  "thinking": {"type": "adaptive"},
  "output_config": {"effort": "low"}
}
```

Leaving out `thinking` also selects adaptive thinking.

**Change 3: some progress updates go blank.** By default, Claude Sonnet 5.6 hides its longer updates. One that runs past a sentence or two is returned as an empty `thinking` block. Since this agent shows updates to users, it needs the thinking display value set so that they are shown.